**Finding why an OpenAI-compatible response ended**

To learn why a response from the Claude API's `POST /v1/chat/completions` endpoint finished, don't look for `anthropic.message.stop_reason` or `anthropic.message.stop_details.category` in the OpenTelemetry data. The `anthropic.chat.completions.create` span replaces both with an array of strings that reports the `finish_reason`, such as `["stop"]`, under the name `gen_ai.response.finish_reasons`. To match the span with a particular HTTP response, compare that response's `x-request-id` header with the span's `anthropic.request.id` attribute, which stores the same value.